**Can a waiting Managed Agents agent resume without a message from me?**

*I assumed that in a Claude Managed Agents session with async tools (beta), the only messages are the ones my application sends. But my waiting agent resumed on a message I never wrote.*

Your application is only one of two sources. An arriving message ends the agent's wait, and it can originate with you or within the session itself. Internal messages come in three kinds:

- a reply from a subagent
- a follow-up sent by the primary thread
- the notice that a workflow run has ended

Messages aren't the only trigger, either. The wait also ends when one of the agent's scripts (the code from which it makes tool calls) gives output or ends.